**Prefix check: trigger and failure conditions**

A prefix check runs on Claude Platform for each request that passes thinking blocks back to a model with preserved thinking, a group that includes Claude Fable 5.2 and Claude Haiku 5.5. Thinking blocks hold the reasoning Claude produced in earlier turns. Two kinds of change make the check fail. The first is any alteration to `system`, `tools`, or an earlier message after a block was produced. The second concerns the blocks themselves: one that sat between other thinking blocks has been omitted or has been moved to a different position.